# Comparison: Pause project and Auto-fix pull requests in Cowork

Two controls limit what Claude does on its own in a Cowork project. Both concern Claude Desktop deployed by an organization with its own model provider and with the project coordinator turned on, where projects have threads for pieces of work.

| | **Pause project** | **Auto-fix pull requests** turned off |
| - | - | - |
| Location | The project's settings, then **Advanced** | **Settings**, then **Claude Code** |
| Effect | Claude stops its work in the project, and scheduled tasks and reminders wait | Threads follow a pull request only when you ask |
| Way back | **Resume** | Turn the switch on |

## Caution for the switch

The switch matters when the organization has set up the GitHub connector. If you have never touched it, its position can mislead you: it can read off while threads follow their pull requests. Turning it on and off again corrects that. A pull request that a thread already follows stays followed until you ask Claude to stop.

## Cautions for a pause

Scheduled items are handled differently at **Resume**. A one-time task whose time passed more than a day ago doesn't run late and is turned off. A reminder that Claude set in a thread does arrive, late.

Messages differ too. One that you sent from the project's page is delivered to Claude at **Resume**. For any other message that Claude didn't get, the project tells you so that you can send it again. Reminders that Claude had already set for itself in that thread wait until you resend the message, delete it, or write something else. A reminder that you asked for waits a day.